"AI Fluency for nonprofits" and "AI Fluency for small businesses" are Claude Academy courses built on the 4D Framework (Delegation, Description, Discernment and Diligence). The nonprofit course has 9 lessons and 1 quiz, takes 4 hours, and covers research, writing, data analysis and organization-wide AI adoption. The small business course has 8 lessons and 1 quiz, takes 3.5 hours, and applies the framework to everyday tasks like research, customer data and operations.